**Q: New here. If I've got a question about using Claude, I just open an issue on the Claude Cookbooks GitHub repo, yes?**

Only for some questions. The issue guidelines in anthropics/claude-cookbooks (`.github/ISSUE_GUIDELINES.md`) send usage questions to three places depending on their type. For API or SDK questions, check the Claude Documentation at docs.claude.com first. For general help, join the Discord community at anthropic.com/discord. An issue is the route for a specific cookbook problem, and that issue should reference the notebook involved.

So trouble with one particular notebook belongs in a GitHub issue that names it, while a broad request for help goes to Discord.